`allowed_callers` is a field on a Claude API tool definition that controls how the tool can be called. The value `"direct"` lets Claude call the tool itself, a code execution caller such as `"code_execution_20260120"` lets it be called from inside a code execution container, and both kinds can be allowed together. Defaults depend on the version: the `_20260209` web search and web fetch tools default to the code execution caller alone, and earlier versions default to `["direct"]`.